Prompts, responses, and artifacts have consistent forms in session transcripts from Anthropic's Compliance API, across local sessions (on users' machines) and remote sessions (in the cloud). User prompts are returned as `text` blocks. Assistant responses are text output only. Content generated for an artifact appears inside tool-call inputs, and each `tool_use` input is truncated to 10,000 bytes by default.